`/reload-plugins` checks how it arrived when a Claude Code session has no interactive terminal (supported from v2.1.260). It runs only if you typed it into the session yourself, for instance in the `-p` prompt or the desktop app's prompt box. Sent by another route, such as Remote Control or a message relayed from Slack, it reloads nothing and replies:

```text
/reload-plugins isn't available over a remote connection in this session.
```